A code-completion tool suggests `Create` while a developer wires up a knitting pattern helper in Go. The goal is simple: store a pattern with Claude once and mention it in later questions about stitch counts. The suggested name is wrong, and so is the developer's second guess, `New`.

In the Claude API Go SDK, the Files API method for sending a file is `Upload`, found under `client.Files`. It takes a context and an `anthropic.FileUploadParams` struct, and it returns the file's metadata together with an error:

```go
meta, err := client.Files.Upload(ctx, anthropic.FileUploadParams{
    File: anthropic.File(f, "scarf.txt", "text/plain"),
})
if err != nil {
    log.Fatal(err)
}
```

The variable `f` is the opened pattern file, and `meta.ID` is the `file_id` for later message requests. The Files API is out of beta, so no beta header is sent; SDK 1.65.0 or later is required.